To keep things tidy, the author of a car-repair diagnosis assistant wrote a separate summarizing function with a bare setup. It drops the mechanic persona in the system prompt and omits the parts-lookup tool, on the theory that a summary needs neither.

For on-demand compaction on the Claude API (beta, header `compact-2026-09-04`), that function should change. A request with `"compaction": {"type": "summarize"}` should carry the system prompt and tools that the rest of the conversation uses. The mismatch has a concrete cost on a model with preserved thinking: it invalidates the thinking in whichever turns the app keeps. Including the parts-lookup tool causes no lookups, since the summarization call reads tool definitions without running them. A conversation that has no system prompt or tools sends none on the compaction request either.